# Decision guide: should you delete a worktree directory that Claude Code rejected?

When Claude Code rejects a git worktree directory (a separate checkout used to isolate a session or subagent), the wording of the message tells you whether deleting it is sensible. A refused directory is left in place since it may contain work, so the choice is yours.

**Do not delete it when the message says `it contains the protected checkout`.** The refused directory is a parent of your main checkout, for example your home directory. Change the worktree path so that it no longer contains the checkout: adjust the path your `WorktreeCreate` hook returns or the target given to the `EnterWorktree` tool.

**Do not delete it when the message says `the protected checkout <path> has a .git entry that could not be examined` or `has git metadata that could not be resolved`.** The fault lies in the main checkout's metadata. These two endings carry trailing advice to recreate the worktree, which doesn't apply to them. Repair the main checkout, for instance a permissions problem or a git `dubious ownership` refusal on its `.git`, and retry.

**Wait when the message says the directory's git identity could not be verified.** The directory may be healthy. Address the named cause first, such as a symbolic link in the worktree's path or git failing to run.

**Delete under two conditions for `belongs to a different repository` or `is a leftover worktree`.** Removal followed by a retry with the same name is an option if there is no work to keep and the project wasn't copied or moved. Otherwise pass a different worktree name, because reusing the name after a copy or move can end in `is already checked out`.

Whenever you do recreate a worktree, salvage needed changes from the old directory first.